Steps that can be undone come first, and the risky one gets rehearsed. If a party will not move, the loop is changed. The execution is spelled out exactly, including the point at which a specialist takes over. A Claude marketplace listing attributes these elements to the review a user receives by asking to have the Tactician take a look, in the negotiation plugin from Lex from SigmaStudioz titled What If the Tactician Built This.